`input_tokens` and `context_management.original_input_tokens` are the two counts that the Claude API token counting endpoint returns for a request that uses context editing (beta, header `context-management-2025-06-27`). The first is the final count after context management is applied. The second is the count before any clearing occurred. Subtracting `input_tokens` from `original_input_tokens` gives the savings. In this JSON response, a 70,000-token prompt shrinks to 25,000:

```json
{
  "input_tokens": 25000,
  "context_management": {
    "original_input_tokens": 70000
  }
}
```